Claude Mythos 5.2 (`claude-mythos-5-2`) sets several rules for Messages API client code. Pass `thinking` blocks back unchanged on every turn, even the empty ones. Handle `stop_reason: "refusal"`, and read `stop_details.category` before the response content. Code that builds the `messages` array itself should run its prefix test against `claude-mythos-5-2` and fix every `prefix_binding_mismatch` entry, which flags a request that changed `system`, `tools` or earlier messages. Such code should also keep conversation history append-only, a habit that keeps the prompt cache warm too.